Developers at a logistics firm run `/login` in Claude Code and are told that gateway hosts must be on the organization's private network, even though the load balancer is internal. Their administrator, Oren, runs Claude apps gateway on Amazon EKS behind an Ingress managed by the AWS Load Balancer Controller.

The `/login` private-network check requires every address that the gateway name resolves to be private. A dual-stack internal Application Load Balancer publishes public-range AAAA (IPv6) records, and the check rejects them. Oren adds this annotation to the Ingress so that no such records are published:

```yaml
alb.ingress.kubernetes.io/ip-address-type: ipv4
```

The annotation is part of the gateway's AWS example, a working example for customer-managed infrastructure rather than a supported production deployment.